Arjun's Claude Code extension reports sync progress by firing a new notification each time, when he really wants one line that updates and then disappears. It also opens a branch picker and relies on a shared variable to learn what was chosen.

Claude Code 2.1.333 (November 30, 2026) covered both for mods, the plugin code that makes `$` calls. `$.ui.toast` gained the options `place`, `key` and `priority`, so a mod can keep, replace and remove one line on the notification bar. That gives Arjun his single sync line.

`$.ui.open` gained `wait`. With it, the call resolves when the pane closes, and it delivers the `value` passed to `$.ui.close`. Arjun's picker passes the chosen branch as that `value`, and the shared variable goes away.